**Questions and answers: Web Search in Claude Desktop behind the Claude apps gateway**

*What decides whether Web Search works?*
The gateway's upstream provider and the gateway's settings decide it.

*Our upstream is Microsoft Foundry, and Web Search is missing from the Claude and Code tabs. Why?*
Check the gateway's policies. Web Search works with Microsoft Foundry, the Anthropic API or Google Cloud's Agent Platform upstream, but a gateway policy that holds settings under `code` turns it off in both tabs.

*One of our models is served by Amazon Bedrock and the rest are not. Does that matter?*
It does. When Bedrock is the upstream for any model, configure the built-in web search, which is the bundled `websearch` server in `managedMcpServers`. Claude Desktop has no view of which upstream the gateway routes a request to.

*Will provider-side search still be used once the built-in server is there?*
No. The app stops offering provider-side search and directs the model's search calls to the built-in server.

*How do we turn search off in that Bedrock setup?*
Add `"WebSearch"` to `disabledBuiltinTools` in the gateway's Claude Desktop overlay. Pick either this or built-in search, because the entry blocks the built-in web search tool as well.

*Can `allowedEgressHosts` restrict search?*
No. That allowlist has no effect on web search, provider-run or built-in. It matters for the next step: the agent fetches pages that it found when their hosts are in `allowedEgressHosts` or public pages have been opened to Web Fetch, the built-in tool that retrieves a URL's contents.